The Tahoe Lead Removal Project, the group that campaigned to have lead telecommunications cables taken out of Lake Tahoe, used Claude to generate environmental reports for a permitting process spanning seven regulatory agencies. Anthropic's case study also reports that Claude helped synthesize the requirements of those seven agencies into comprehensive permit applications, which demonstrated that removing the cables was feasible.